**Q: cloudflared is running and I've supplied the tunnel token by hand, yet no requests arrive from Claude. What could I have skipped?**

Check whether a CA certificate is registered. Anthropic will not connect to an MCP tunnel on Claude Platform (research preview) until one is, so a tunnel without it carries no traffic. Since you supplied the token yourself, you are on manual setup, where this job is yours: register the CA in the Claude Console, then give your tunnel stack a server certificate signed by that CA. Under the other option, programmatic access, the stack generates the CA certificate and registers it automatically. The rule ensures that payloads are always encrypted while crossing Cloudflare's network.